**`workspace_id` unlocks Managed Agents for organization-scoped keys**

`workspace_id` in the Anthropic Terraform provider block lifts one limit on a personal or service account key that is scoped to the organization: with it set, the key can manage Claude Managed Agents resources on the Claude API.

```hcl
provider "anthropic" {
  organization_id = "00000000-0000-0000-0000-000000000000"
  workspace_id    = "wrkspc_00000000000000000000000"
}
```

Service accounts, workspace service accounts and federation resources remain out of the key's reach. Managing workspaces requires that the key's user or service account have the admin organization role.